Sofia, a QA engineer, starts signing up for the Claude Console with her work email and sees no option to join her team's organization. That option comes from organization discovery, which shows matching organizations at sign-up only after an Admin has enabled it, and her company hasn't turned it on.

An email invitation is another way into a Console organization. An Admin can send one, and an existing member of the organization may send one too, so Sofia can ask the teammate beside her who already belongs to it.

If she prefers to go to an Admin, that person also has the option of adding her directly from the Console's Members page.